The `HttpClient` interface is what a developer implements to run the Anthropic Java SDK, the Java library for the Claude API, on a completely custom HTTP client. Three steps are involved. First, swap the `anthropic-java` dependency for `anthropic-java-core`, the artifact that holds the core SDK logic and has no OkHttp dependency. Second, write a class that implements `HttpClient`. Third, construct `AnthropicClientImpl`, or `AnthropicClientAsyncImpl` for asynchronous calls, using the new class. Those implementation classes are exposed by `anthropic-java-core` and can work with any HTTP client.